Taking over an inherited setup script, Yuki finds that it creates project areas by sending only a name. She wants to know what that implies for review by Anthropic and for where retained data goes.

In the Claude API's Create Workspace endpoint (`POST /v1/organizations/workspaces`, beta organization API), those choices belong to `inference_data_privacy`. When the field is omitted, `human_review` defaults to `enabled`, so Anthropic's human review applies. Both `safeguards_storage` and `transcripts_storage` default to `internal`, meaning no External Storage: safeguards data goes to Anthropic's storage (or the provider's storage on a cloud provider's platform), and no transcript copies are made.

There is one exception. For an organization with zero data retention, `safeguards_storage` defaults to `none`. To choose other values, Yuki must send the field with `efs-2026-10-01` in the `anthropic-beta` header.